**Q: Our sales manager wants a ballpark the moment an RFQ lands. I assume the Claude for Manufacturing intake step will give rough machine hours or a price if we ask for one?**

That assumption is mistaken. When someone asks for hours or a price at intake, the `customer-inquiry-intake` skill tells Claude not to estimate them. Claude is instead to say that this work is the step of another skill in the plugin, `quote-build`, which comes after the bid is confirmed.

Intake on an RFQ (request for quote) stops at the registers of missing and ambiguous information, the questions drafted for the customer, and the recommendation on whether to bid. Hours, cycle times and costing are left to `quote-build`, and confirming the bid is the estimator's call.